Text that shows up twice in a reply can come from a model switch in the Anthropic Ruby SDK. With the beta `BetaAutoResumeMiddleware` active, a fallback model begins the text anew and does not pick up where the earlier text ended. The fix concerns only the display: erase what the reply has shown since the last tool result, while the history you send back stays unchanged. Iterate over the stream's events with `stream.each` to catch the moment, since `stream.text` omits the marker. That marker is the `fallback` block.